# How to handle a user message while an async tool is running

This procedure applies to async tools on the Claude Messages API, here in an agent built on `claude-opus-5-6`. An async call is one that your application first answered with a `tool_result` whose `status` is `"running"`. Claude calls the `wait` tool when it has nothing else to do until a result arrives, and your application *holds* that call by leaving it unanswered.

**When the message arrives during a held `wait` call**

1. Stop holding the call and answer it with an ordinary `tool_result` block.
2. Add any late results, meaning further results for the running calls, to the same `user` message.
3. Put the user's text last. Every `tool_result` block must precede text, though the blocks can appear in any order relative to each other.
4. If a call will still be running afterward, Anthropic recommends extending the wait answer's `content` with a space followed by this text:

```text
If a message from the user follows that you have not answered and it needs a tool call, make that call now. Otherwise write your reply in a response with no call, even if you can only say that the work is still running. Do not call wait in that response.
```

**When the message arrives while Claude is calling other tools**

No `wait` call is pending, so nothing can carry that instruction, and Claude's reply frequently fails to reach your application. If the user's message isn't urgent, queue it. Send it once Claude either calls `wait` alone or ends its turn.

**What to expect in the interface**

Text that Claude writes ahead of a `wait` call isn't always delivered to you as a `text` block, so avoid designing a chat view that depends on that text being present.